# How to get access to Enterprise Frontier Safeguards

Enterprise Frontier Safeguards (EFS) is in beta. For an organization on Claude Models on Google Cloud (Anthropic managed), access depends on two conditions: the organization has accepted the EFS terms, and Anthropic holds a record that it doesn't process protected health information (PHI). Once that record exists, the organization can't use HIPAA readiness.

**Check your agreements first.** A company that has both a Business Associate Agreement (BAA) with Anthropic and Legacy Zero Data Retention (ZDR) should use EFS in a new organization. Such a company should not declare its current organization free of PHI, whether in the Verification Portal or through its account team.

**Accept the terms.**

1. In the Claude Console, open the Programs page at platform.claude.com/settings/programs.
2. Find the **Enterprise Frontier Safeguards** card and click **Accept terms**.
3. If the button isn't there, click **Open Verification Portal** on the same page and click **Accept terms** in the portal. The portal can first ask you to confirm the program requirements.
4. If the portal asks about PHI, follow its prompts. If it doesn't raise the subject, ask your Anthropic account team to add the record.

**Read the portal card if it offers something else.** A card labeled **Apply** means that your company still has to apply for EFS. A card labeled **View** means that an application already exists. Open it and look for **Finish setup**, which leads to the terms. Without that button, wait for the decision on the application.

When the portal won't open, or none of these cases accounts for the missing access, ask your Anthropic account team or contact support.